# Two ways a chart appears in Claude Code: a comparison

Claude Code gained the ability to draw charts in its command-line interface (CLI), according to an Anthropic changelog entry dated November 20, 2026. The entry describes two situations in which a chart shows up in the terminal. One of them involves MCP servers, meaning servers that use the Model Context Protocol.

| | Requested chart | Chart under MCP metrics |
|---|---|---|
| What leads to it | The user asks Claude Code for a chart | An MCP server supplies metrics results |
| Where it appears | In the terminal | In the terminal, under the metrics results |
| What draws it | easel | easel |
| User action Anthropic describes | Ask for the chart | Turn these charts off in `/config` if unwanted |

**What the two share.** Both kinds are the work of easel, a mod built into Claude Code that was new at the time of the announcement. In Anthropic's words, "The charts come from easel, a mod built into Claude Code."

**Where they differ.** The first kind begins with the user, and asking for a chart is how Anthropic tells people to start. The second kind accompanies metrics results from an MCP server, so the decision left to the user is whether to keep seeing it. Someone who prefers those results with no chart underneath makes that change in `/config`.